**What should I search our codebase for before pointing it at `claude-opus-5-6`?**

*Specifically response parsing. We have Python SDK scripts plus one streaming chat.*

Search for anything that finds text by position. Claude Opus 5.6 has thinking on for every request, so the first content block of a response can be a `thinking` block. Two patterns break:

- Non-streaming indexing such as `content[0].text`
- A stream handler that treats the first block as text

Fix both by checking each block's `type`. For the scripts, given a `response` from `client.messages.create`:

```python
for block in response.content:
    if block.type == "text":
        print(block.text)
```

The streaming chat needs the same rule: decide what a block is from its `type`, whatever its place in the stream.